**Telling Claude whether a skill is yours or Anthropic's**

Who made a skill decides how you reference it in a `client.beta.messages.create` call from the Anthropic Python SDK. For something you uploaded yourself, supply the ID that `client.skills.create` gave back and set the type to `"custom"`. For a skill that Anthropic ships, such as the PowerPoint one, supply its short ID, `"pptx"`, and set the type to `"anthropic"`. The Claude Cookbook tutorial (October 15, 2025) requests the `"latest"` version in both cases, placing the entries in `container.skills`.

```python
container={"skills": [{"type": "anthropic", "skill_id": "pptx", "version": "latest"}]}
```